Someone who administers just one of a company's three linked Claude API organizations doesn't qualify to accept terms for the group, because the role is needed in all three. If the other two were on Microsoft Foundry, Claude Platform on AWS, or Claude Models on Google Cloud (Anthropic managed), the single role in the Claude API organization would be enough. This is the rule for who accepts the Platform Zero Data Retention terms for organizations linked in the Verification Portal.